# Questions and Answers: Skills from a GitHub Repository in Claude Managed Agents

These answers cover Claude Managed Agents (beta, flag `managed-agents-2026-04-01`) on Anthropic-hosted `anthropic_cloud` environments. Self-hosted sandboxes do not clone GitHub repositories and do not discover repository skills.

**Does the agent definition need to list the skills?**
No. A skill, meaning a directory with a `SKILL.md` instruction file, arrives with the mounted repository. There is no upload step, no `skills` field on the agent, and no version bookkeeping.

**What must `SKILL.md` start with?**
It opens with YAML frontmatter that carries `name` and `description`, and the instructions follow.

```
---
name: cookbook-audit
description: Audit an Anthropic Cookbook notebook based on a rubric. Use whenever a notebook review or audit is requested.
---
```

**How is a branch or commit selected?**
The session's `github_repository` resource has a `checkout` field that pins either one. A branch is written as follows:

```python
"checkout": {"type": "branch", "name": "main"}
```

**Where does the repository appear in the container?**
By default it is mounted at `/workspace/<repo-name>`, so `claude-cookbooks` appears at `/workspace/claude-cookbooks`. The resource's `mount_path` field overrides that location.

**Is there a public repository for trying the feature?**
Yes. `anthropics/claude-cookbooks` on GitHub includes the `cookbook-audit` skill shown above, with a scoring rubric in `style_guide.md` and a script named `validate_notebook.py`. Mounting `https://github.com/anthropics/claude-cookbooks` in a session gives the agent a skill that combines instructions, a reference file and a runnable script.